On Claude in Microsoft Foundry, a browser-testing agent clicks through a checkout flow and piles up page descriptions. Its developer counts tokens by hand to decide when to write a recap, and would like the platform to take over that job.

The agent uses message threads (beta header `message-threads-2026-08-12`), which keep the conversation on the server. A thread accepts one form of the `compact_20260112` edit, known as compaction at a token threshold: the API writes the summary once the conversation reaches that size. This option is offered on the Claude API, Claude Platform on AWS, and Claude in Microsoft Foundry.

Compaction on demand cannot be used with threads. If the agent must compact at a moment of its own choosing, it can write the summary in code and send it as an ordinary message in a new create request with `system` and `tools`.